**`/status` in Claude Code**

`/status` opens the Claude Code Settings interface on its Status tab, which lists the version, model, account and connectivity. The command works while Claude is responding, so there is no need to wait for the turn to end. The tab includes a `Session kind` row. In a background session, that row reads `background job · attached` when a terminal is attached and `background job · unattended` when none is. In any other session it reads `interactive`.